**Code review: a Claude Code step in a CI job**

The change under review adds this command to a CI job that runs on several machines:

```bash
claude -p "Extract the exported function names from src/core/style.js"
```

**Comment 1: the setup can differ between machines.** The `-p` flag runs Claude Code headless, as a one-shot command, but on its own it loads the same context as an interactive session: hooks, skills, plugins, MCP servers and the CLAUDE.md file. Since this job needs every machine to start alike, please add `--bare`, which skips auto-discovery of all five and also makes startup faster.

**Comment 2: know what remains in bare mode.** With `--bare`, Claude has the Bash, file read and file edit tools. Anything beyond that must be passed in with a flag, such as `--settings` or `--mcp-config`.

**Comment 3: authentication changes.** Bare mode does not use your subscription login. Set `ANTHROPIC_API_KEY` in the job before the command runs.

**Comment 4: the next step needs an array.** The command as written returns prose. Combine `--output-format json` with `--json-schema` so that Claude's output is constrained to a schema, then read the matching object from the `structured_output` field of the JSON response.

Suggested revision, with `ANTHROPIC_API_KEY` already set:

```bash
claude -p "Extract the exported function names from src/core/style.js" \
  --bare \
  --output-format json \
  --json-schema '{"type":"object","properties":{"functions":{"type":"array","items":{"type":"string"}}},"required":["functions"]}' \
 | jq '.structured_output.functions'
```

The final `jq` filter emits only the `functions` array, ready for the script that follows.